**Asked by a Python developer:** What's the smallest bookkeeping that detects completion of workflow work?

**Answer:** One dict is enough. With the Python SDK for Claude Managed Agents (beta), add each workflow run when it is created, remove it when it ends, and stop on an `end_turn` idle with nothing left:

```python
open_runs: dict[str, str] = {}

for event in stream:
    match event.type:
        case "workflow_run.created":
            open_runs[event.workflow_run_id] = event.name
        case "workflow_run.status_ended":
            open_runs.pop(event.workflow_run_id, event.workflow_run_id)
        case "session.status_idle":
            if event.stop_reason.type == "end_turn" and not open_runs:
                break
```

Here `stream` comes from `client.beta.sessions.events.stream(session_id)`. The second argument to `pop` falls back to the ID if the run isn't in the dict. This covers only the completion test: other stop reasons, tool calls and `session.status_terminated` need branches too. After an interrupt, count only an idle that follows your next `user.message` or `user.define_outcome`.